**Letting a freelancer edit, and bring in a colleague**

Nadia runs marketing for a furniture maker on a Claude Team plan. She built a campaign page in Claude and wants a freelance designer to change it. The designer has also asked to add his assistant.

Email invitations for Claude artifacts (beta on Pro, Max, Ultra, Team, and Enterprise plans) cover both needs. Nadia opens the artifact, clicks "Share," types the designer's address, selects the Invite option, chooses "Editor" under Their access, and clicks "Invite." An Editor from outside her organization can invite others, just as editors inside it can, so he can add the assistant himself. As the artifact's owner, Nadia is notified when someone else invites a person or changes an invited person's access.

Two limits apply to the designer. He can't delete the artifact, and images and videos are the only files he can upload to it.